At a regional newspaper, the developer of a headline-suggestion tool is asked what Anthropic keeps from the tool's requests. The tool calls Claude through Microsoft Foundry. He starts by copying an answer from a colleague whose archive project runs in a different Azure subscription.

The colleague's answer may not describe his tool. For Claude in Microsoft Foundry, under both the Hosted on Azure and Hosted on Anthropic options, the retention settings (what Anthropic retains from calls) are configured by Anthropic for each Azure subscription.

To get the right answer, he identifies the subscription that the headline tool uses and asks about that subscription's retention settings. Either of two contacts can take the question: the newspaper's Anthropic account team or its Microsoft seller.